Someone who needs a pricing calculator or a dashboard can describe it to Claude and get a working result. That result can draw on live data, it lets the user put questions to Claude from within it, and it can be installed as an app on a Windows or Mac computer. Anthropic's name for a thing made this way is an artifact.